**Q: I'm planning a headless nightly run of the Claude for Manufacturing morning report. Can that session publish the dashboard with nobody present?**

A: That is unverified, according to the plugin's scheduling document: no scheduled run has been observed publishing or updating an artifact. Because it isn't known whether a scheduled, unattended session can publish at all, the plugin's pulse checks for the publish tools on every run. When they are absent, it falls back to the page in the conversation and says that the dashboard was not updated. A skill never claims that a scheduled run published anything, since only that run's own tool results can say so.